# Worked example: a long refactoring session in Claude Code 2.1.341

A developer spends an afternoon on a refactor with Claude Code 2.1.341, released December 9, 2026. Four of that version's changes show up along the way.

**Approving the plan.** Claude presents a plan, and "Yes" is the selected option. The developer starts typing, "keep the old function name for now." Since 2.1.341, words typed while "Yes" is selected go to Claude as feedback. Had the developer been in VS Code, a related change would matter: permission prompts and questions there leave the keyboard in the message box, so typing can go on when one appears.

**Working in auto mode.** The developer has a database process running that was launched by hand, while Claude starts its own test server. Version 2.1.341 changed auto mode to tell Claude to stop only the programs that it started. The test server falls within that instruction. The database does not, unless the developer asks Claude to stop it.

**Compacting.** The conversation grows long, so the developer runs `/compact` to summarize it. The release sped this up by writing the summary directly, with no draft beforehand. Auto-compact and `/rewind` received the same treatment.

**Stepping away.** An agent finishes, and the developer leaves for a two-hour meeting with the agents view still open. Before this version a finished agent stayed ready for one hour. From 2.1.341, it usually stays ready for up to 4 hours, provided that the view remains open.